A freelancer juggles repositories for five clients and retypes the same review checklist in each: bugs, speed, suggestions, a score. He would like to write it once and have it everywhere he uses Claude Code.

A user-level output style fits. It is a markdown file of saved instructions, and storing it as `~/.claude/output-styles/code-reviewer.md` makes it available across projects:

```markdown
---
name: Code Reviewer
description: Thorough code review assistant
keep-coding-instructions: true
---

You are an expert code reviewer.

For every code submission:
1. Check for bugs and security issues
2. Evaluate performance
3. Suggest improvements
4. Rate code quality (1-10)
```

The frontmatter sits between the `---` lines, and the prompt text follows. `keep-coding-instructions: true` retains Claude Code's software engineering instructions, which reviewing still benefits from. That line has no effect in sessions on the shorter system prompt, where `CLAUDE_CODE_SIMPLE_SYSTEM_PROMPT` set to `0` selects the full one on any model.